**Q: Before I scope this project: what has to be true for an organization's Security posture data to come through the Compliance API?**

Three conditions must hold together:

1. The organization is on Claude Enterprise.
2. Security posture, the claude.ai page that compares settings with Anthropic's recommended controls, is available to it.
3. Its parent organization has the Compliance API enabled.

Then the Activity Feed records attestation activities (changes to people's recorded statements about controls) and the results endpoint returns the organization's results. You also need a Compliance Access Key with the matching scope: `read:compliance_activities` for the feed, `read:compliance_org_data` for the endpoint, or `read:org_audit` for either.

The endpoint can still return 404 if the page has been turned off, and it does so for some organizations even when the page is on.